An admin ready to agree to the Enterprise Frontier Safeguards (EFS) terms needs to know where to click. Whether the company uses Claude Models on Google Cloud (Anthropic managed) or Claude Platform on AWS, the starting point is the same address in the Claude Console: https://platform.claude.com/settings/grants. That URL leads to the Grants or Programs page, and the button to look for there is labeled **Open Verification Portal**.